**Design note: running an Agent SDK reviewer on your own cron**

*Context.* We want a read-only repository review that runs with nobody watching, following the Claude Cookbook scheduled repository reviewer for the Python Claude Agent SDK.

*Permissions.* An unattended job cannot answer a prompt. The agent therefore uses `permission_mode="dontAsk"`, which never prompts and denies whatever was not pre-approved. Its built-in tools are limited to `Read`, `Glob` and `Grep`, so it has no write tool.

*Bounds.* Both `max_turns` and `max_budget_usd` are set, with values chosen for a scheduler, so each run is limited in turns and in spend.

*Scheduler interface.* Cron invokes the companion script `scheduled_review.py`. The script writes `VERDICT` and completion lines that can be found with grep. Failure handling is deliberately narrow: an `except ResultError` path exits non-zero.

*Dependencies.* The typed `ResultError` arrived in `claude-agent-sdk` 0.2.140, so that release is the minimum. The host also needs Python 3.11 or later and an Anthropic API key.

*Alternative considered.* Managed Agents provides managed hosting configured through the Claude API. It would host the agent loop and its workspace, and a scheduled deployment would start a session on a cron cadence of our choosing. As of August 26, 2026 it was in beta, and with it the repository under review enters the hosted session workspace. It is the option to revisit if we stop wanting to operate the scheduler and infrastructure.

*Decision.* We run the scheduler and the review environment ourselves, so we use the Agent SDK script on cron.